**Claude Agent SDK: explicit tools and a developer-driven loop**

The Claude Agent SDK makes tool definitions explicit. A developer declares each tool's schema, and the SDK does not rely on type-hint introspection, meaning the derivation of a schema from a function's type annotations. The loop that runs the agent is also the developer's to drive. For most apps ported from the OpenAI Agents SDK, the outcome is more boilerplate for each tool and less boilerplate everywhere else.